Skiers ask a resort assistant on Claude Opus 5.6 about lift queues, and each answer gets a one-turn note like "It is 10:42." The backend rebuilds history from a template, so old notes get the current time, and it sometimes deletes them to save tokens.

Neither step is safe, and deleting saves nothing. These notes are turn-scoped system messages (`clear_at: "next_user_message"`, beta header `mid-conversation-system-clear-at-2026-08-21`) in the Messages API. Once a later user message exists, a note is cleared and adds no input tokens to the response's usage or to a token count.

It still belongs to the conversation history and must be resent verbatim. Dropping it, changing when it clears, or refreshing its timestamp or token count makes every later thinking block fail the prefix check on models with preserved thinking, and the request can get a 400 error. Store each note as sent, and append a new one for the new time.